An engineering lead at a logistics firm, Amara, hears three complaints about an assistant connected to a large Model Context Protocol (MCP) server. It often picks the wrong tool, requests are slow and expensive, and her developers dread editing the sprawling tool list.

All three symptoms appear in the problem statement of the MCP Progressive Disclosure Working Group, which studies long flat lists of MCP primitives (Tools, Resources, Prompts, Tasks):

- **Context overload**: a primitive list loaded into an LLM's context can overwhelm the model and lead to confusion and poor selection.
- **Inefficient operations**: long lists in the context consume many tokens, which increases processing cost and response latency.
- **Poor developer experience**: without organizational tools, primitives are harder to manage and maintain.

These problems are within the group's scope, so Amara can describe her team's use case and constraints in GitHub Discussions on the modelcontextprotocol/progressive-disclosure-wg repository.